**Decision Guide: Does the CB Insights Plugin for Claude Fit the Work?**

Three questions help a team compare its needs with what the Claude marketplace listing for CB Insights describes.

*Does the work involve private companies?* That is the condition the listing sets for its audience. It names three groups the plugin is built for: corporate strategists who are looking for acquisition targets, VCs (venture capital investors) who are screening deal flow, and business development teams who are searching for new partners.

*Is the task one the plugin is described as supporting?* According to the listing, Claude equipped with the plugin serves as a research agent for private markets. It can source companies, put together market maps, write drafts of investment memos and keep watch on competitors, with CB Insights' predictive intelligence powering each of these. A team whose need matches one of those four activities is within the described scope.

*Is the underlying data the kind the team needs?* The listing says users can tap into 11M+ double-validated company profiles and more than 20 years of technology research. It also cites coverage of recent equity deals, which it calls leading, along with proprietary taxonomies, unique scores and hidden signals. The listing's stated aim for this material is finding and analyzing companies that are relevant and high in potential.

A VC who screens incoming deals and needs a first draft of an investment memo, for example, matches a named audience and a named task. The descriptions of data quality, such as "double-validated" and "leading," are the listing's wording.